A secondhand bookshop chain scans the day's intake after closing. A script then sends each title to the Claude API, one request after another, to write shelf blurbs that staff print the next afternoon. The same codebase also powers a "find me something similar" chat on the website.

A cost profile asks about latency tolerance for each call: is a user waiting on every response, or can some work batch? The chat has a shopper waiting. The blurbs have no one waiting, which makes them a candidate for batch processing, a free win that lowers the price without lowering output quality.

Batch adds latency, so the chat stays as it is, and seconds get reported beside dollars when both matter. With Usage and Cost Analytics API access, grouping costs by `service_tier` shows what already batches; Claude Enterprise organizations cannot split by service tier.